**Q:** We got burned by a catch block that swallowed an error without a word. Can one of the PR Review Toolkit agents look for that kind of thing?

**A:** That is the job of `silent-failure-hunter`, the error-handling agent in Anthropic's PR Review Toolkit plugin. It looks for silent failures in catch blocks, inadequate error handling, inappropriate fallback behavior and missing error logging, and it flags the severity of each error handling issue it finds. Run it after implementing error handling, while reviewing try/catch blocks, and before finalizing a pull request that includes error handling. According to the README, prompts like these trigger it:

```
"Review the error handling"
"Check for silent failures"
"Analyze catch blocks in this PR"
```